`next_page` is the response field that drives manual paging on Claude API list endpoints that use `page` cursors. Each response holds its items in a `data` array and a cursor for the following page in `next_page`. Send that cursor as the `page` query parameter, optionally with `limit` to cap the items per page, as in this request to the beta Sessions API:

```
GET /v1/sessions?limit=20&page=<next_page value>
```

Repeat until `next_page` is `null`, which means there are no more results.